**`lifecycle`, `deprecated_at` and `created_at`**

In the Claude API's beta Models API, `lifecycle` states a model's current stage: `active`, `deprecated` or `retired`. `deprecated_at` is an RFC 3339 datetime string for the model's most recent deprecation, filled in for `deprecated` and `retired` models and `null` while the model is `active`. `created_at` gives the release time in the same RFC 3339 format, though it may hold an epoch value when the release date is unknown.